The constant `STATIC_CAR_INSURANCE` supplies car coverage facts to Anthropic's Python support chatbot example for the Claude API. It is a triple-quoted string wrapped in `<static_context>` tags, and `STATIC_ELECTRIC_CAR_INSURANCE` does the same job for electric cars. It lists five numbered standard coverages and three optional ones:

```python
STATIC_CAR_INSURANCE = """
<static_context>
Car Insurance Coverage:
Acme's car insurance policies typically cover:
1. Liability coverage: Pays for bodily injury and property damage you cause to others.
2. Collision coverage: Pays for damage to your car in an accident.
3. Comprehensive coverage: Pays for damage to your car from non-collision incidents.
4. Medical payments coverage: Pays for medical expenses after an accident.
5. Uninsured/underinsured motorist coverage: Protects you if you're hit by a driver with insufficient insurance.

Optional coverages include:
- Rental car reimbursement
- Roadside assistance
- New car replacement
</static_context>
"""
```